**`attestations` on `desktop_extension_allowlisted`**

`attestations` is an optional array on the `desktop_extension_allowlisted` activity, which the Claude Compliance API (`GET /v1/compliance/activities`) records when a desktop extension is added to an organization's allowlist. The array lists the legal attestations given with that change and is empty when the request carried none. Every entry is an object with two strings: `type`, the kind of attestation, and `content_hash`. One `type` value is "safe_for_phi", which stands for acceptance of the HIPAA notice shown for the change.